**The same 1920×1080 screenshot passes on one Claude model and gets refused on another. Bug? And could a fallback model end up with a shrunken copy?**

That is expected. For an image block with `"transformations": {"oversized_image": "error"}`, the Messages API compares the image against the limits of every model named on the request. At 1920×1080, a standard-tier model would need to downsize to 1456×819, so the request is rejected. The high-resolution tier can take those dimensions as they are.

As for your second question, the answer is no. The server-side fallback feature, which is in beta, never serves an image marked `"error"` in resized form, whichever of its modes you use.